**I opened the Agent Battle viewer at `:8088/view` to watch my Minecraft bot, and all I get is an empty blue screen. How do I get the picture back?**

The `cwc-fix` command in anthropics/cwc-workshops attributes a blank blue viewer to a y<0 bug in prismarine-viewer. The repair has two steps. First, apply the patch script from the `bot` folder and restart the stack:

```bash
(cd bot && node patch-viewer.cjs) && ./setup.sh --restart
```

Second, hard-refresh the browser page, using Cmd-Shift-R or Ctrl-Shift-R depending on your system.